How can a night-shift supervisor at a translation bureau see the agent job backlog without being able to pull jobs herself? The developer worried he would need one permission per screen.

A single IAM action is enough on Claude Platform on AWS. `GetEnvironment` authorizes four reads on a Claude Managed Agents environment:

- `GET /v1/environments/{id}` for the environment.
- `GET /v1/environments/{id}/work` for its work.
- `GET /v1/environments/{id}/work/{work_id}` for one work item.
- `GET /v1/environments/{id}/work/stats` for work statistics.

Polling is outside that set. Although `GET /v1/environments/{id}/work/poll` uses the same HTTP method, it maps to `ProcessEnvironmentWork`. A policy that allows `aws-external-anthropic:GetEnvironment` and omits `ProcessEnvironmentWork` gives the supervisor all four views and no ability to poll for work.